The privacy-legal cold-start-interview skill in anthropics/claude-for-legal includes a migration step for the plugin's practice profile. It looks for a populated CLAUDE.md, meaning one with no `[PLACEHOLDER]` markers, at the old cache path:

```
~/.claude/plugins/cache/claude-for-legal/privacy-legal/*/CLAUDE.md
```

If such a file exists there but not at the config path, `~/.claude/plugins/config/claude-for-legal/privacy-legal/CLAUDE.md`, the skill has Claude copy it to the config path and show the user what was migrated.